An Owner of a Claude Enterprise organization is two weeks from moving the first group of staff to Claude Desktop on 3P, where inference runs on the company's third-party provider. People keep asking how their chats will come along, and the identity team wants to rework single sign-on the same month.

Each user imports their own history, and admins prepare for that in three steps:

1. Turn on member data export and the import wizard.
2. Choose any optional import settings, such as the import prompt, the organization allowlist, and rollout by group.
3. Confirm that devices can reach the hosts that sign-in import needs.

The identity team should wait. Changes to the claude.ai SSO connection and SCIM directory are best postponed until the last import, or scheduled between waves of users.